An accounting startup builds an agent that reconciles invoices supplied by its customers. The task never involves the internet, and the developer has been adding "do not search online" to the system prompt.

Claude Managed Agents (beta, header `managed-agents-2026-04-01`) lets the agent definition switch those tools off directly. The `agent_toolset_20260401` entry in `tools` accepts a `configs` list, where each item names a tool and sets `enabled`. To disable web search and web fetch with the Python SDK:

```python
agent = client.beta.agents.create(
    name="Invoice Reconciler",
    model="claude-opus-5-6",
    tools=[
        {
            "type": "agent_toolset_20260401",
            "configs": [
                {"name": "web_search", "enabled": False},
                {"name": "web_fetch", "enabled": False},
            ],
        },
    ],
)
```

Search and fetch have separate entries, `web_search` and `web_fetch`, so an agent that needs neither lists both names with `enabled` set to `False`.